# Worked example: one headers helper for two MCP servers

An administrator of Claude Desktop on 3P has two `managedMcpServers` entries, named `tickets` and `wiki`, and wants one script to supply their tokens. Each entry points `headersHelper` at the script, which must be an absolute path to an executable that prints a JSON object of HTTP headers on stdout. The relevant part of the first entry:

```json
"name": "tickets",
"headersHelper": "/opt/acme/mcp-headers",
"headersHelperArgs": ["production"],
"headersHelperTtlSec": 600,
"headersHelperRefreshBufferSec": 90
```

The POSIX shell script follows, where `/opt/acme/get-token` stands for the company's own token tool:

```sh
#!/bin/sh
[ -n "$1" ] || exit 1
case "$CLAUDE_CODE_MCP_SERVER_NAME" in
  tickets) token=$(/opt/acme/get-token tickets "$1") ;;
  wiki)    token=$(/opt/acme/get-token wiki "$1") ;;
  *)       exit 1 ;;
esac
printf '{"Authorization": "Bearer %s"}\n' "$token"
```

The app normally sets `CLAUDE_CODE_MCP_SERVER_NAME` to the entry's `name` when it runs the helper. The script quotes the variable, matches it against the two names it expects, and hands literal names to the token tool so that the variable never reaches another command.

The first check exits when the argument is absent, because an app version that doesn't know `headersHelperArgs` passes nothing. The argument `production` is valid: it is not empty and has no double quote, percent sign or control character. It is also not a secret, which matters because arguments show up in the app log and to other processes on the device.

The printed headers are merged over the entry's static `headers`, and the helper's value wins when both set the same header. With these numbers the headers have a 600-second lifetime (the default is 300), and the helper re-runs mid-session 90 seconds before expiry (the default is 60). The buffer should exceed the script's typical runtime.